**Is `reach` recalculated every time I fetch a plugin version? We have some old versions I'd like to trust.**

Don't count on a fresh calculation. In the Plugins API for Claude Enterprise, `reach` is the value (`remote`, `privileged`, or `contained`) that summarizes how far a plugin version extends on members' machines and beyond. The server normally determines it at the time the version is stored, applying the rules in force then.

For older versions, that means the reported value can understate how far the version really reaches. If you want to examine an old version yourself, the API lets you download its files for review with `GET /v1/organizations/plugins/{plugin_id}/versions/{version}/content`.